On-demand tool loading and prompt caching work together in the Claude API. A tool can be absent from the initial system prompt, get loaded when tool search returns its `tool_reference`, and leave the existing cache entry valid. One placement rule follows: the `cache_control` breakpoint goes on a tool that loads from the start, never on one that waits for tool search. The wait tool can't be deferred this way and returns a 400 error if you try. A tool is marked for this treatment with `defer_loading: true`.